**Four mistaken assumptions about Claude Models on Google Cloud**

Two offerings put Claude in a Google Cloud project: Claude Models on Google Cloud (Anthropic managed) and Claude Models on Google Cloud (Google managed). Their names are close, which invites these errors.

**"Using Claude always involves an Anthropic organization."** The Google managed offering involves none. Google operates the models inside Google Cloud's Agent Platform, and Google Cloud is also the party that manages your rate limits there.

**"If Anthropic manages it, the charges arrive outside Google Cloud."** The Anthropic managed offering is billed through Google Cloud Marketplace, and what you owe is listed on your Google Cloud bill. Google managed charges land on that bill as well, where Google Cloud bills them as Agent Platform usage.

**"A feature seen working on one offering needs no check on the other."** Support is stated feature by feature. Each feature's page, which you find through the Features overview, has an Availability section that names the offerings supporting it. Read it for the specific offering you run on, and read it again for the destination when you plan a move. Each offering's own page also covers feature support.

**"The first choice is permanent."** You can go from Google managed to Anthropic managed or the reverse. Each direction has separate steps, and the ones to follow are those for the offering you are moving to. There is also a way in from outside: if you hold an existing Anthropic organization and call `api.anthropic.com` with an API key, those calls can be moved to the Anthropic managed offering.